**How do I control reasoning depth on Claude Haiku 5.5?**

*On earlier Claude models I set `budget_tokens` by hand to decide how long the model could think. What number should I pick for Haiku 5.5?*

You are describing extended thinking, the manual `budget_tokens` mode that belongs to earlier models. Claude Haiku 5.5 uses adaptive thinking, where the model itself judges how much thinking a request calls for. It is on by default.

Your control over it is the `effort` parameter, which steers how deeply the model thinks. If you leave `effort` unset on the Claude API, Claude Haiku 5.5 uses `medium`. So the choice to make is an effort level rather than a token budget.